**How to add a new Claude model to a routing gateway that uses thinking**

A gateway that forwards requests to several Claude models can't assume that they all take the same `thinking` settings. Follow these steps on the Claude API for each model that you register.

1. **Ask the Models API.** Read the model's `capabilities.thinking.types` field and save the result in the route's record. It states which thinking type values the model accepts, and it is the field to recheck whenever a thinking configuration misbehaves.

2. **Prefer adaptive thinking.** In this mode Claude skips reasoning on requests that it can answer directly. Use it wherever step 1 shows that the model accepts it.

3. **Treat extended-only models as temporary.** If a model offers extended thinking alone, an adaptive request to it fails with a 400 `invalid_request_error` that reads `adaptive thinking is not supported on this model`. Configure that route for extended thinking for now, and schedule its replacement by a model with adaptive thinking, because extended thinking is deprecated.

4. **Map `display` values to betas.** The `display` field in `thinking` selects what callers see of the reasoning. Two of its values are in beta and need the gateway to send a specific beta name:

| `display` value | Feature | Required beta |
|---|---|---|
| `"updates"` | Progress updates | `thinking-display-updates-2026-08-18` |
| `"titles"` | Thinking titles | `thinking-display-titles-2026-12-01` |

5. **Tell callers the limits.** Progress updates are notes between tool calls and exist only on models that write them. Thinking titles are delivered only to streaming requests, and not for every block.